A founder building an agent on Claude Managed Agents may want it to reach Slack, email, an issue tracker, a brokerage or their own backend, yet be unable to connect that service during the session. Perhaps the credential is missing, OAuth would take too long, or they prefer not to stop. Anthropic's launch-your-agent Claude Code skill, a reference implementation in the anthropics/launch-your-agent GitHub repository, handles this situation in `.claude/skills/launch-your-agent/references/mock-connectors.md`, its mock-connectors reference.